The reference custom tool loop for Claude Managed Agents is asynchronous Python. The developer supplies two `async` functions: `call_tool`, which executes a custom tool, and `approved_by_user`, which asks whether a call may proceed. The loop awaits them, answers calls side by side and retries failed sends through its `send` helper.

```python
async def confirm(call) -> None:
    approved = await approved_by_user(call.name, call.input)
    await send(
        {
            "type": "user.tool_confirmation",
            "tool_use_id": call.id,
            "result": "allow" if approved else "deny",
        }
    )
```